**Claude Opus 5 code review at lower effort**

Claude Opus 5 keeps its code review accuracy at lower settings of effort, the parameter that controls how much the model thinks. Since `low` and `medium` use a fraction of the tokens and latency of higher levels, this supports splitting review into two stages. A fast pass runs at review time, and a more thorough pass follows later.